**Q: How do I estimate what a new Claude model tier would cost at low effort before I've run my eval on it?**

Project it at matched effort. This is the cost-plausibility screen, which decides which tiers belong in a model × effort cost search. For each candidate tier, multiply that tier's token prices by a low-effort billing texture, meaning the profile of tokens your workload bills when run at low effort.

You normally have that profile from the round-0 diagnostic, where you ran one or two cheap configurations on the old model at a different effort. If the only texture available is the baseline's at its own effort level, discount it by the effort ratio measured in round 0 first. Compare the projection against the screening bar only after that discount.